**Q: Every review season I struggle to remember what my reports actually shipped months ago. Can the performance review skill in Anthropic's HR plugin help me find evidence?**

A: It can if a project tracker is connected. The `performance-review` skill, part of the human-resources plugin in anthropics/knowledge-work-plugins, refers to that connector with the placeholder `~~project tracker`. With one connected, the skill tells Claude to pull completed work and contributions for the review period, and to reference specific tickets and project milestones as evidence. Without a tracker, the `/performance-review` command still works standalone, but you supply the context and details. The skill points to CONNECTORS.md for checking which tools are connected.